`InitSDK` initializes the Zoom Meeting SDK for Windows. It takes an `InitParam` and returns an `SDKError`, which equals `SDKERR_SUCCESS` when initialization worked. The example in the Zoom plugin's Windows Meeting SDK skill points the web domain and support URL at zoom.us, selects English, and enables logging and dump generation:

```cpp
using namespace ZOOM_SDK_NAMESPACE;

bool InitMeetingSDK() {
    InitParam initParam;
    initParam.strWebDomain = L"https://zoom.us";
    initParam.strSupportUrl = L"https://zoom.us";
    initParam.emLanguageID = LANGUAGE_English;
    initParam.enableLogByDefault = true;
    initParam.enableGenerateDump = true;

    SDKError err = InitSDK(initParam);
    if (err != SDKERR_SUCCESS) {
        std::wcout << L"InitSDK failed: " << err << std::endl;
        return false;
    }
    return true;
}
```